**Replacing "improve" and "fix" when delegating to Claude Code in the cloud**

A request that only says to "improve" or "fix" some code names a direction but not a finish line. That gap matters in Claude Code cloud sessions, which run on cloud infrastructure while the user is free to step away, and which end with Claude creating a pull request for review. A more effective prompt states the specific results that count as done, such as returning a 429 status once a rate limit is exceeded or keeping all tests passing after a refactor. These stated results are the task's success criteria.